Every question put to a ski resort's chat assistant is supposed to trigger a snow report lookup, so the OpenAI SDK code names that function and insists the model call it. During a Claude evaluation, the same request succeeds on one model and returns a 400 error on another.

That pattern comes from `tool_choice`, the request field that controls whether the model must call a tool. The OpenAI SDK compatibility layer for the Claude API supports it with limits. Some Claude models return a 400 error when a tool call is forced, whether by `"required"` or by naming a function. On those models the setting to use is `"auto"`:

```python
tool_choice="auto"
```

The function's `name`, `description`, and `parameters` in `tools` remain fully supported, so the resort's tool definition itself does not have to change.